The `metadata` object of an Open Cybersecurity Schema Framework (OCSF) 1.6.0 event takes three identifiers unchanged from an Anthropic Compliance API Security posture activity: `id` becomes `metadata.uid`, `type` becomes `metadata.event_code`, and `organization_uuid` becomes `metadata.tenant_uid`. The `org_`-prefixed `organization_id` stays out of `metadata` and is stored as `unmapped.organization_id`.

```json
"metadata": {
  "uid": "activity_01Kp5RvNd8Wc3TgMy6BxQf4Z",
  "event_code": "org_security_control_attestation_updated",
  "tenant_uid": "91012d09-e48b-438e-a489-1bebfd8fa6f9"
},
"unmapped": { "organization_id": "org_01JuY4bkwkH1x4PodBJaWmh2" }
```